A photographer has a call with a software sales rep tomorrow. He knows which contract terms he wants changed but not how to say it.

The negotiation playbook in the SaaS example for the contract-review skill, part of Anthropic's Small Business plugin, is a table with Flag, Ask and Framing columns. Each row pairs a requested change with a line to say to the vendor. Two rows from the example, written for a consulting firm:

| Flag | Ask | Framing |
|---|---|---|
| Liability cap | Raise to 12 months (USD 2,400) or USD 50K for security incidents | "We handle client data — we need the liability cap to reflect actual risk" |
| Termination cure | Add 15-day cure period | "We need a chance to fix issues before access is cut off" |

The other two rows cover the auto-renewal window and the data license.